A new inside-sales coordinator at a fabrication shop has two problems on one customer request. Nobody mentioned packaging, and the delivery date differs between two pages. He is unsure whether both mean writing to the customer and waiting.

The `customer-inquiry-intake` skill in Anthropic's Claude for Manufacturing plugin sorts them by cause. The packaging field is missing, meaning nobody said. It needs a question to the customer, the customer resolves it, and it takes as long as a reply takes. The delivery date is ambiguous, meaning two sources disagree. It needs a decision, usually by the estimator, and the shop resolves it itself, sometimes after asking. That often takes minutes. So the packaging goes out as a question, while the date goes to the estimator, who may or may not need to check with the customer first.